# Troubleshooting: Claude isn't available in Claude Academy

Claude in Academy is the organization setting on Team and Enterprise plans that allows members to use Claude features, such as Ask Claude and Quiz me, within Claude Academy. These entries cover the common reports.

**A learner sees "Claude in Academy is off for your organization."**
Have the learner ask an owner of the organization to turn the setting on. If the learner uses Claude with more than one organization, also check the sign-in, since the session may belong to the wrong one.

**An owner sees "Your organization's policy doesn't allow changing this setting."**
This text accompanies a locked toggle and appears in organizations that have a HIPAA-ready configuration, where Claude in Academy isn't available. Users in such an organization can still sign in to Claude Academy and view courses.

**A learner worries that coursework stops while the setting is off.**
It doesn't. An organization that has the setting off loses the Claude features only. Its users continue to sign in, take courses, and earn completion badges.

**The setting is off, yet a colleague is using Claude in a lesson.**
Check which account the colleague used. The organization setting has no effect on someone who signs in to Claude Academy with a personal Claude account. Free, Pro, and Max users can use Claude there with no admin action, and their questions count toward the usage of their own plan.

**A Pro subscriber can't find an admin to ask.**
None is needed. On the individual plans (Free, Pro, and Max), signing in to Claude Academy with the Claude account is the only step.